**How to handle a failed request to add a credential with the Claude Tag API**

This procedure applies to the Claude Tag API (beta, Claude Enterprise organizations only, header `anthropic-beta: experimental-claude-tag-2026-10-21`) when a request that adds a credential to a Bundle does not succeed. It covers two outcomes that call for opposite reactions.

1. Read the HTTP status and the code in `error.details.error_code`, if the response has one.

2. If the status is `503` and the code is `create_outcome_unknown`, send the identical request again. The message reads:

   ```text
   the credential may or may not have been stored; send the request again, which adds no duplicate
   ```

   The API was unable to confirm the write, so you cannot tell from this response whether the Bundle now holds the credential. Resending is safe because a second copy is not created. If the resend returns `credential_already_exists` (status `409`), the credential in `error.details.credential_id` is usually the one that your first attempt added, and in that case nothing more is needed.

3. If the status is `400` and the code is `credential_limit_exceeded`, make a change before trying again. The message, "the bundle holds as many credentials as it can", tells you that the Bundle has reached its credential limit. Free a slot by deleting a credential, or direct the request at another Bundle.

4. If you need to contact support about either failure, copy the `request_id` out of the response body and include it in your message.

For step 4 to be possible later, have your client log the `request_id` from the body of every failed response together with the status and error code.